Management Team is the third section of the Task 1 (Company Research) document in Anthropic's initiating-coverage skill, part of the financial-services repository. It holds a 300-400 word bio for each of 3-4 key executives, along with board composition and governance, insider ownership, and an assessment of management's track record. Every bio must include the executive's current role, prior experience, key accomplishments and education, with enough detail to assess track record and capabilities.